# Questions and answers: ongoing monitoring with Claude Managed Agents

Claude Managed Agents offers scheduled deployments, which run an agent on a recurring schedule, and vaults, which store credentials that agents use as environment variables. Anthropic announced scheduled deployments and vault environment variables in public beta.

**Can a scheduled agent report on application health?**
Rakuten says its power users run scheduled deployments on production logs and metrics, which lets a product manager see how an application is doing without creating an analytics dashboard. Teams across Rakuten also use them to analyze spreadsheet data and turn out reports or decks weekly or monthly.

**Can an agent keep track of follow-ups between people?**
Ando uses scheduled deployments this way for hiring and sales teams. Working autonomously, its agents watch channels for proposed next steps, follow up at the point those steps are due, and send reminders about meetings.

**Can an agent watch data held in authenticated databases?**
KERNEL connects its agent to the databases where it tracks usage and customer conversations, using environment variables in vaults. Usage of KERNEL's browser infrastructure can surge quickly, often just after a customer deploys. According to KERNEL, the agent pulls 30 days of daily usage in seconds, flags surges as they happen, and helps the team check with customers that the activity is intended.

**What happens when a stored key has to change while sessions are running?**
The developer updates the key in the vault. Running sessions of Claude Managed Agents pick up the new value the next time they make a call.